**How to archive a federation issuer**

Archiving a federation issuer in the Claude API takes the issuer's ID and an OAuth access token that has the `org:admin` scope. That token can come from `ant auth login --scope org:admin` or from a workload identity federation rule, while an Admin API key is refused. The caller posts to a path ending in `/archive`:

```
POST /v1/organizations/federation_issuers/{federation_issuer_id}/archive
```

Without the `/archive` suffix, the same POST would be the update call. With it, the request is the Archive Federation Issuer operation.